**Q: How does a hook tell the coordinator that an agent finished?**

In the agent state pattern from the plugin-settings skill (part of the plugin-dev plugin in anthropics/claude-plugins-official), the Claude Code hook uses `tmux send-keys`. It first pulls two fields, `agent_name` and `coordinator_session`, out of the YAML frontmatter of the agent's settings file, using `grep` to find each line and `sed` to strip the key. It then sends a completion message to the coordinator. Here `$FRONTMATTER` holds the text between the file's `---` markers:

```bash
AGENT_NAME=$(echo "$FRONTMATTER" | grep '^agent_name:' | sed 's/agent_name: *//')
COORDINATOR=$(echo "$FRONTMATTER" | grep '^coordinator_session:' | sed 's/coordinator_session: *//')

# Send notification to coordinator
tmux send-keys -t "$COORDINATOR" "Agent $AGENT_NAME completed task" Enter
```

With the skill's sample `.claude/multi-agent-swarm.local.md`, the target is `team-leader` and the message names `auth-agent`.